While reading debug output from a freight-quote bot, a new teammate sees it contact an unfamiliar Anthropic endpoint before its first Claude API call. No API key is configured anywhere, and he asks how the bot gets in.

He is watching the token exchange of Workload Identity Federation. The Anthropic SDK takes the JWT signed by the bot's identity provider and sends it to `POST /v1/oauth/token` with the `jwt-bearer` grant defined in RFC 7523.

Anthropic checks the JWT in two ways: against the issuer's JWKS, the public keys for verifying signatures, and against the match conditions of the federation rule, which binds that issuer to a service account. When verification succeeds, the response carries a short-lived access token of the form `sk-ant-oat01-...` that acts on behalf of the rule's target service account. The response format follows RFC 6749 §5.1.